**Q: Skyline's a C# project, so I take it the lab's Claude Code work never went beyond C#?**

It did go beyond C#. The nightly test management module for Skyline, the MacCoss Lab's protein analysis software, was coded in Java as part of the LabKey Server scientific data web portal. Three years before Anthropic's article on the lab, principal developer Brendan MacLean had stopped adding features to that module after losing the developer who maintained it. He then had a skilled LabKey developer create setup documentation using Claude Code. With that in place, MacLean spent less than a day adding features he had wanted for years and updating the page layout with CSS, which in the past he had only ever employed designers to produce.